# Prediction exercise: an administrator's save on a pinned plugin

**Setup.** An organization-owned Claude Enterprise plugin is pinned to version A (`served_version_pinned: true`), and content scanning is on. An administrator saves version C in claude.ai. Predict each outcome before reading the answer.

**1. The pin was last set through the Plugins API today, after November 8, 2026. Is C served?** No. C is stored and is not served until someone chooses it, whichever version was newest before the save.

**2. The pin was last set in claude.ai and A was the newest version.** C might become the served version without anyone choosing it, and `served_version_pinned` stays `true`. The same applies if the newest version was a waiting one, stored pending its content scan.

**3. The pin was last set in claude.ai, and an unserved API upload B was the newest.** C is stored and is not served until someone chooses it.

**4. A is still served and the plugin object's `content_scan` reads `completed` with `pass`. Has C passed?** That field says nothing about C, because it describes only the served version. Read C with `GET /v1/organizations/plugins/{plugin_id}/versions/{version}`.

**5. You send `POST /v1/organizations/plugins/{plugin_id}` with `served_version_id` set to C. What comes back?** The answer depends on C's own scan:

- `null`, or `completed` with `pass` or `warn`: the request is allowed.
- `processing`: `409 scan_pending`.
- `completed` with `fail` or `unknown`: `400 scan_failed`.
- `errored` with a `reason` other than `scan_unavailable`: `400 scan_failed`.
- `errored` with `scan_unavailable`: the scan is checked again and that result decides the response.